**Am I right that Chat, Cowork and Code in the Claude desktop app are three separate AIs built for different jobs?**

They are not separate AIs. Chat, Claude Cowork and Claude Code are three ways to work with Claude in the desktop app, and Anthropic's deployment guide states that all three share the same Claude underneath. The thing that changes is the workspace around it.

Chat is conversational and needs no setup. Claude Cowork adds folder access, connectors, skills and scheduled runs for producing finished documents. Claude Code supplies codebase access, diffs, git and development environments for software work.